How much work a network forward proxy adds to a Claude Enterprise MCP tunnel deployment depends on whether it intercepts TLS. The shortest path has just three tasks: giving the stack the proxy's address, configuring the proxy, and carrying on with the deployment. That path applies to a forward proxy that does no TLS interception.